**One afternoon in a data-analysis session with Claude Sonnet 5.5**

An analyst opens a long conversation with a tool-using assistant built on the Claude Messages API. It runs Claude Sonnet 5.5 with adaptive thinking, the mode where the model determines when and how much to think, and it uses prompt caching to reuse earlier turns. Effort, the setting for how much work goes into each response, begins at `low`.

**Early questions.** The analyst asks for row counts and column names, and the answers arrive with no thinking. At lower effort, Claude Sonnet 5.5 can skip thinking entirely on simpler problems.

**A hard question.** She next asks why two revenue reports disagree, and the application moves to `high`. It has two ways to do so. Sending a new top-level `output_config.effort` on the next request can invalidate some or all of the prompt cache. A per-message change keeps the cache, so the application adds a `system` message to `messages` that sets the level for the turns that follow. This needs model support, which Claude Sonnet 5.5 has on supported platforms. It also needs adaptive thinking: with `thinking: {"type": "between_tools"}`, a per-message change to a different level returns a 400 error.

**After the change.** The model now thinks more readily and at greater length, because in adaptive mode effort affects both how often and how deeply it thinks.

**Inside the tool loop.** The assistant runs a query, and the follow-up request that handles the returned rows shows no thinking even at `high`. Requests that only process tool results can go without thinking whatever the effort level.